The triage rules of the inbox-manager skill, in Anthropic's Small Business plugin, attach examples to the signals that send an email to "Needs you," the bucket for mail the owner must personally act on. For a decision only the owner can make, they cite approving a change order and accepting or declining a job. For money moving, they name an invoice over the owner's threshold, a refund request and a payment dispute. For an unhappy customer, they list a complaint, an escalation and a second email with a sharper tone.